**Asked by a careful hobbyist:** The report-everything review prompt for Claude Sonnet 5 includes this line, and I have no verifier built:

```text
Do not filter for importance or confidence at this stage - a separate verification step will do that.
```

Is the prompt off-limits until I build one?

**Answer:** You can use it now. The recommended coverage prompt, which tells Claude Sonnet 5 to report every issue including uncertain and low-severity ones, can be used without an actual second step in your pipeline. Building one later is still worth considering, because taking confidence filtering out of the step that finds bugs often helps. The same prompt also asks for a confidence level and estimated severity per finding, which gives a future filter something to rank by.